**What exactly goes in `ANTHROPIC_FOUNDRY_RESOURCE`? I copied the endpoint from my Foundry setup, but I'm not sure Claude Code wants the whole thing.**

It wants only the resource name. In Claude Code, `ANTHROPIC_FOUNDRY_RESOURCE` is the environment variable that names your Microsoft Foundry resource, and its value must be a bare name: 2 to 64 letters, digits and hyphens, with no hyphen at the start or end. A full endpoint URL is not accepted, and neither is the host name on its own.

If your endpoint is `https://my-resource.services.ai.azure.com/anthropic`, the resource name is `my-resource`:

```bash
export ANTHROPIC_FOUNDRY_RESOURCE=my-resource
```

Restart Claude Code after you change the value.